Two sessions of the same Claude Managed Agents (beta) agent can differ in whether dynamic workflow runs are available. Imagine one created before the agent had dynamic workflows disabled and another created after: the first still has them on, and the second has them off. The cause is that a session takes a copy of the setting when it is created, and later changes to the agent don't reach that copy. The setting in question is the agent's `workflows` member, within its `multiagent_20261001` block.